Organization-level capability settings in Claude Enterprise decide which capabilities, meaning Claude's built-in features such as chat or web search, are enabled for the whole organization. They are governed separately from the admin permissions on custom roles and aren't part of them. Only Owners and Primary Owners can change which capabilities are enabled at this level, even where other members hold admin permissions.